A communications officer at a small charity has been asked to produce more campaign visuals without more hours in the week. His team designs in Canva and writes with Claude, and he wants to know what joining the two would offer before he raises it with his director.

The Claude marketplace listing for the Canva connector states the offer. According to the listing, users can "browse, summarize, autofill, and even generate new Canva designs directly from Claude." It presents the connector as making Canva a native part of the user's AI workflow, and calls the result "an AI-powered design agent that helps you create polished visuals faster, with less friction." The speed claim is the listing's own description, so he should report it to his director that way. If they go ahead, the listing's "Add to Claude" link is the starting point.